The Claude Tag usage page, at `claude.ai/admin-settings/usage/claude-tag`, is where an admin sets the spend limit, the monthly cap on how much of the organization's usage balance Claude Tag can use. The admin enters an amount in the organization's billing currency. The limit applies across every paired workspace, resets at the start of each month, and can be changed at any time. Some organizations don't see this page, and it is not available to those billed through a reseller.